A developer maintains a meeting-notes summarizer that customers deploy in different clouds. His config file has grown a separate model-name entry for each destination, and he suspects that most of those entries could collapse into one.

For Claude Opus 5.5, most of them can. The model ID, the string that selects the model in a request, is `claude-opus-5-5` on five platforms: the Claude API, Microsoft Foundry, Claude Platform on AWS, Claude Models on Google Cloud (Google managed), and Claude Models on Google Cloud (Anthropic managed).

One default value of `claude-opus-5-5` covers all five. The exceptions are the two Amazon Bedrock options, which add prefixes: `anthropic.claude-opus-5-5` on Amazon Bedrock and `global.anthropic.claude-opus-5-5` on Amazon Bedrock (bedrock-runtime). Claude Platform on AWS uses the plain ID despite the AWS name, so it belongs with the default group.